**Q: How does Claude Code pick which skill to use? I assumed it goes by the folder name.**

The deciding field is the `description` in the frontmatter (the metadata block) of the skill's `SKILL.md` file. Claude reads what you asked for, compares it with the descriptions of all the skills available, and activates those that match. Take this description:

```yaml
description: Reviews pull requests for code quality. Use when reviewing PRs or checking code changes.
```

Ask Claude Code to review a PR, and Claude checks that request against the descriptions and finds this skill relevant. Since the choice rests on that text, write it to say both what the skill does and when it applies, as the example does.